To check what has happened in a Claude Managed Agents session by polling, without opening a stream, request the session's events and loop through them. Each item tells you its kind through `type` and identifies itself through `id`, and the items sit in the response's `data` property.

```typescript
const events = await client.beta.sessions.events.list(session.id);
for (const event of events.data) {
  console.log(`${event.type}: ${event.id}`);
}
```

The TypeScript method that performs this request is the beta call `client.beta.sessions.events.list(session.id)`.